Chunk, CircleCI's Claude-powered agent, operates as a closed loop: a natural language task goes in and a validated pull request (PR) comes out. Claude generates a fix, CircleCI pipelines validate it, and Claude reattempts if the pipeline fails. The PR that reaches the customer is already "green." The continuous integration (CI) pipeline serves as attestation that the change meets testing, linting and static analysis standards.